A contributor who wants to know who sponsors an MCP (Model Context Protocol) proposal, which kind of review it requested, or which review cycle it targets can find those details in one public place. The same record shows the proposal link, the sponsoring group's representative, the readiness date, whether the proposal aligns with the roadmap, and the named maintainer sponsor if one has been assigned. That record is an entry in the SEP review queue at voting.modelcontextprotocol.io/p/seps, kept by the release managers as set out in SEP-3398, the Process proposal created 2026-09-17 and accepted 2026-10-14.